**Q: macOS, Claude Code exits, message has `plutil timed out after 5 seconds`. Broken profile?**

Not necessarily. On macOS, that timeout can appear even when the managed preferences profile, one of the ways an organization deploys Claude Code's managed settings, is valid. It belongs to the `Unable to read managed policy settings.` error, which Claude Code shows when a deployed source exists but couldn't be read and no other admin source supplies a policy.

Check the wording of your message. If it says `Reading them timed out` or `The read did not finish`, try again first. Contact your administrator if it keeps happening.